A 400 error on a `user.tool_confirmation` in a Claude Managed Agents multiagent session (beta) can come from confirming too early, before the call's own event has reached the session-level (primary) stream. That event is an `agent.tool_use`, `agent.mcp_tool_use`, or `agent.custom_tool_use`. The gap exists because its ID can show up first, inside `stop_reason.event_ids` of the subagent's `session.thread_status_idle` event.